**History intact, reasoning gone**

Tool calls (`tool_use`), their replies (`tool_result`) and ordinary text can all hold their positions in a conversation while the thinking blocks around them are treated as if they never existed. The Claude API gives a request this treatment when a model that keeps only the turn in progress receives a user message that isn't a tool result. The behavior is called stripping earlier thinking. By default it applies to Claude Haiku 4.5, plus Claude Sonnet 4.5, Claude Opus 4.1, Claude Opus 4 and Claude Sonnet 4 on platforms still serving them. Stripped thinking neither uses the context window nor gets billed.